**One company login, two deployments**

A manufacturer runs two deployments of self-hosted Claude Managed Agents: a general one for office tasks, and a restricted one whose workers reach factory systems. Both use single sign-on through the same identity provider. An engineer asks what stops a login token meant for the office deployment from working on the factory one.

The answer lies in each deployment's single sign-on settings. Give each deployment `audiences` entries that no other deployment lists. A deployment configured this way refuses the other deployments' tokens.

Role assignment needs equal care, because every caller with a role can run sessions in every environment of a deployment. In each trust level's deployment, give a role only to the callers allowed at that level, and set no `default_role`. For the manufacturer, only approved plant engineers receive a role in the factory deployment.